# Tutorial: finish a long answer, then ask a follow-up (Python SDK)

Here Claude Opus 5.6 writes a long handbook with Resumable Messages (beta), where a paused response returns a token that continues the turn. The code resumes by hand and then prepares the next question.

```python
import anthropic

client = anthropic.Anthropic()
MAX_REQUESTS = 6  # our own limit for the turn

messages = [{"role": "user", "content": "Write a 20,000-word handbook on Git."}]
blocks, token = [], None

for _ in range(MAX_REQUESTS):
    resumption = {"type": "enabled"}
    if token:
        resumption["token"] = token
    turn = [{"role": "assistant", "content": blocks}] if blocks else []

    with client.beta.messages.stream(
        model="claude-opus-5-6",
        max_tokens=32768,
        messages=messages + turn,
        resumption=resumption,
        betas=["resumption-2026-10-08"],
    ) as stream:
        response = stream.get_final_message()

    pause, details = None, response.stop_details
    if details and details.type in ("max_tokens", "server_timeout", "pause_turn"):
        pause = details.resumption
    if not (pause and pause.type == "available"):
        token = None
        break
    blocks = blocks + response.content
    token = pause.token

if response.stop_reason == "end_turn":
    messages.append({"role": "assistant", "content": blocks + response.content})
    messages.append({"role": "user", "content": "Add a glossary."})
```

The loop has two exits. It breaks as soon as `stop_details` lacks an `available` token, and the code then inspects `stop_reason`. The `details.type` test matters because `stop_details` has no `resumption` field at stops such as `end_turn` or `tool_use`. The loop also ends after `MAX_REQUESTS`, since one turn can pause many times.

At `end_turn`, all blocks of the turn go into a single `assistant` message, and the follow-up request is sent without a token. Production code also handles the rare `schema_enforcement_failed` case, which this example omits: discard that response and run none of its tool calls.

An app that renders text live needs one more step. The resumed stream restarts the incomplete block and marks that output `replayed: true`. Hide what was already shown, and still build the block from all deltas.